Besides `plugin_name_taken`, `POST /v1/organizations/plugins` in the Claude Enterprise Plugins API has two more `409` responses. `skill_name_taken` applies when the plugin is going into the library marketplace and one of its skills has an organization skill's name; rename the skill, or remove the organization skill in claude.ai. The other carries no `error_code`. Either another upload with the same name to the same marketplace is in progress, or a plugin this API does not list holds the name. Retry with backoff, and change the manifest `name` if it persists for more than a few minutes.